A reviewer can sign off on a trade study without re-running the numbers when the memo shows that the winner held at every plausible weighting of the criteria. That stability is the evidence that makes the recommendation strong. Accordingly, trade-study-report, a skill in the Claude for Manufacturing plugin, treats a no-flip outcome as a finding in its own right, to be given as much prominence in the memo as news that the decision is fragile.